**Why Claude Code denies a dangerous `rm` away from the terminal**

A removal of a critical path like `~` may be refused outright in the VS Code extension's chat panel, the Desktop app, a `-p` run, or an Agent SDK session, on Claude Code v2.1.281 and later. The same refusal meets an in-process teammate or a background-started subagent. In each case no permission prompt is available to ask you. At the terminal, you would see a time-limited approval prompt. This is the default in `auto` permission mode for any critical-path removal that the classifier, the model reviewing actions in that mode, leaves undecided.